A developer working on a real-estate listing generator in Ruby has a puzzling bug. The token count prints correctly, no error appears, and yet the listing text never shows on screen. The code looks like this:

```ruby
message = stream.accumulated_message
puts message.usage.output_tokens
stream.text.each { |text| print(text) }  # prints nothing
```

The cause is the order of the calls. In the Claude API Ruby SDK, `stream` is the object returned by `client.messages.stream`. Its `accumulated_message` method waits for the end of the stream, so the stream has been consumed by the time it returns. Once consumed, `stream.text`, the helper that yields text as it arrives, has nothing to yield. Calling `stream.text` first fixes the bug:

```ruby
stream.text.each { |text| print(text) }

message = stream.accumulated_message
puts message.usage.output_tokens
```

With this order the listing prints live and the final usage is still available afterwards.